A student preparing for the bar with Anthropic's claude-for-legal law-student plugin will see their weakest subjects return again and again, because the plugin targets those subjects by design. The record of which subjects are weak comes from the student's profile. That profile is a `CLAUDE.md` file located at `~/.claude/plugins/config/claude-for-legal/law-student/CLAUDE.md`.